**Q: Installed a plugin in Claude Code, and the summary says "Part of the plugin didn't load". Where's the why?**

Look at the **Errors** tab. In your Claude Code terminal session, run:

```text
/plugin
```

Then open **Errors** to read the reason for the failure.

The message you saw signals a load error. Claude Code prints an install summary after each plugin install from the panel, and two phrases in that summary point to a load error: `The plugin couldn't` and `Part of the plugin didn't load`. Either one sends you to the same tab. For comparison, a plugin that is usable in the session right away gets the summary `Plugin is now active.`